**Questions and answers: team members' location and Claude**

*Which products do these answers cover?*
They cover Anthropic's commercial products, such as Claude for Work and the Anthropic API, which are the subject of the Anthropic Privacy Center article "Does Claude use my team members' location?". People on the consumer products Claude Free, Pro or Max should consult the separate consumer article, which also applies when accounts from those plans use Claude Code.

*Does Anthropic collect GPS coordinates from my team?*
No. At present Anthropic collects no precise location data from its users, and that includes location inferred from GPS, Wifi or Bluetooth.

*Is any location used at all?*
Yes, in coarse-grained form and in two ways. One is optional collection that improves product features like web search. The other is mandatory collection for security and anti-abuse.

*How do the two differ technically?*
For features like web search, the location is determined from IP address and resolves to a city or region. For security and anti-abuse, it is inferred from IP address together with other signals and resolves to a country or region.

*Which one can be switched off?*
Only the optional, feature-enhancing use can be disabled. The security and anti-abuse use has no toggle.